**Returning to the dialog after running the AWS setup file**

If the setup file for your Amazon S3 bucket has already been run, there's no tooling left to choose, and you can move directly to **Test setup** in the Claude Console. Otherwise, you first decide how to build the AWS resources for Enterprise Frontier Safeguards customer-owned storage, which is in beta. You can deploy them with **CloudFormation**, apply them with **Terraform**, or build them with **Your own tooling**. That decision is made in the **Create in AWS** step of the **Connect storage** dialog.